**Q: I have three Python validators for Claude's outputs (`validate_json`, `validate_python`, `validate_regex`), each returning 10 if the text parses and 0 if it doesn't. How do I run the right one per test?**

Write a small dispatcher that reads each test case's `format` field, which holds "json", "python", or "regex":

```python
def grade_syntax(output, test_case):
    if test_case["format"] == "json":
        return validate_json(output)
    if test_case["format"] == "python":
        return validate_python(output)
    return validate_regex(output)
```

A format of "json" sends the output to `validate_json`, and "python" sends it to `validate_python`. The function never tests for "regex" explicitly. Anything that is neither "json" nor "python" falls through to `validate_regex`. The value it returns is the syntax score for that test case in your prompt evaluation.